Consolidating vendors, a procurement-software team decides to send its supplier-email drafting requests to Claude Models on Google Cloud (Google managed), that is, through Google Cloud's Agent Platform. The migration lead copies a list of features into the design document and ticks every line as applying to the new route.

One tick has to go. Access Transparency doesn't cover a customer's requests to Claude Models on Google Cloud (Google managed), so the design cannot count on it for these drafting calls.

The same list includes Enterprise Frontier Safeguards (EFS), which deserves its own line. EFS is offered in beta on Agent Platform, where Cloud Storage buckets in the customer's project hold encrypted copies of covered prompts and responses, and access comes from the Anthropic account team. Setting up EFS does not change the first point: the lead records Access Transparency as not covering this traffic.